**Max number of certs per call when listing MCP tunnel certificates? And what if I don't specify?**

On the Admin API's beta endpoint List Tunnel Certificates (`GET /v1/organizations/tunnels/{tunnel_id}/certificates`), the optional `limit` query parameter is a number that caps how many certificates come back. Leave it out and the default of 20 applies. The smallest accepted value is 1 and the largest is 1000.

```
GET /v1/organizations/tunnels/{tunnel_id}/certificates?limit=100
```

The endpoint itself is deprecated: `/v1/tunnels` on the Claude API supersedes it, and it will be removed once the migration window ends.